**Q: Is Claude Opus 3 up to date on things from 2024 and 2025?**

Don't expect it to be. Claude Opus 3 was trained on data up until August 2023. That date is its knowledge cutoff, the point up to which its training data runs, and both 2024 and 2025 come after it. Opus 3 may not be aware of events or information from after August 2023, and when asked about more recent events it may not have accurate information. Other Opus models have much later cutoffs. Claude Opus 4.6 was trained on data up until August 2025, and Claude Opus 5.6 was trained on data up until October 2026.